**Q: Synthesize Bio plugin for Claude: bulk only, right? No single-cell?**

No, it handles both. The Synthesize Bio plugin, which lets Claude generate and analyze gene expression data from a "virtual human", supports the bulk RNA-seq modality and the single-cell RNA-seq modality. Its listing in the Claude marketplace says so in one line: "Supports both bulk and single-cell RNA-seq modalities." The expression profiles on this platform are generated by Synthesize Bio's Gene Expression Model (GEM) from an experiment that you describe in a natural language prompt, for example "tumor vs normal lung tissue".